**Worked example: chasing a late supplier with Claude for Manufacturing**

A buyer using the supplier-quote-request skill of the Claude for Manufacturing plugin has sent a quote request to three suppliers, due 28 October. Two have bid and Example Metalworks has not.

*The count.* The skill has days past due computed in code, from today's date and the due date, and entered in the figures block. Example Metalworks is not marked `declined`, since going quiet never earns that status.

*The comparison.* It may proceed with two bids, but it has to carry a note such as "2 of 3 bids; Example Metalworks has not responded, 6 days past the 28 Oct due date". The buyer decides, including whether to wait.

*The chase.* The skill drafts a follow-up for the buyer to send, between delimiters:

```
=== SUPPLIER CHASE — SENDABLE — VEND-5141 Example Metalworks ===
…
=== END ===
```

Inside go the event reference, the package, the original due date and a new date. That date is the buyer's choice, so Claude is told to ask for it or leave a blank.

*The request to add pressure.* Suppose the buyer wants to tell Example Metalworks where a competitor landed. The skill returns the draft without that detail and gives one sentence of explanation: a competitor's price in a chase is the incumbent's-price leak in another envelope. A chase stays silent about other bids, including the fact that any exist, so its only pressure is the deadline and the package. The outbound check, which reads each block alone and rejects content such as another supplier's name, runs on this block too.

*The record.* The chase is logged as drafted until the buyer reports having sent it, and only then as chased.